The step sequence of an eval-driven cost-reduction search for a Claude app is meant to be followed as given. It begins with Step 0, caching health, continues with Step 1, an audit of the existing prompt and request configuration, and then reaches Step 2, the model × effort walk. Each step holds its position because running it later would corrupt or waste the steps in between. Caching health comes first, for instance, since it gates the accuracy of every subsequent cost measurement.